The head of a small assay development team has stopped estimating the impact of new projects because any number feels like a guess, and he assumes good tools find users by themselves. Two key principles of the Optimization Function Selection skill in Anthropic's bio-research plugin address both habits. "Avoid Default State" tells scientists to work actively against irrelevance and non-use; the skill holds that the default state of every new discovery is irrelevance and of every new technology is non-use. "Compare, Don't Absolute" says to assess impact by comparison rather than in absolute terms, since even a rough comparison beats ignoring impact. In practice he can use the skill's comparative table, scoring his project, two benchmarks and an alternative as low, medium or high on each axis.